After a sales team generated a twelve-slide deck, Oksana, who maintains the company's trace reports, found a batch of slide edits with no approval value. She assumed the field had been lost.

In Claude for PowerPoint with a Claude account sign-in, Claude can build several slides at once with the `delegate_slides` tool, which uses slide workers. On a custom OpenTelemetry collector, available to Claude Enterprise organizations such as hers, each tool call that the add-in runs or refuses for a worker has an `agent.tool_execution` span. Its parent is the span of the `delegate_slides` call.

These worker spans carry no `tool.accept_decision`, the attribute that records whether approval was required, because a worker's call never asks for approval. One decision covers the workers' edits, and it is recorded on the `delegate_slides` span. Oksana's report should read the value from that parent.